Answerable from memory is an eval audit check for cases about real, named entities. It asks whether the model can answer from parametric memory, the knowledge it already holds, even though the case is intended to test retrieval or tool use. If the goal is to measure whether the model can do the work, choose subjects obscure or synthetic enough that recall alone doesn't carry the case.